Process-based assignments, as Claude Academy's Teaching AI Fluency course describes them, use documentation to make a student's invisible decision-making visible. Annotated chat logs are one example, and recorded narrations are another. This type of AI Fluency assignment is presented in the lesson "Designing assignments for AI Fluency" next to outcome-based and reflection-based assignments.